**Q: C# SDK, self-hosted Claude Managed Agents. The agent saved fine with `Speed` set to `"fast"`, yet its turns fail. If it saved, isn't fast mode supported?**

A successful save proves only half of it. Fast mode has two separate conditions:

- **The server accepts fast mode for the model.** Without this, saving fails with `fast speed not supported for model`. Your agent passed this check.
- **The inference provider serves the model in fast mode.** Without this, the agent saves, but its turns can fail, which matches your symptom.

Check whether your provider really serves that model in fast mode. Until both conditions are true, leave the field out. It is named `Speed` in C# and Go, and `speed` in other languages.